The prompt cache read rate is the percentage of a Claude model's base input price charged for reading tokens from the cache, and it varies by model:

| Rate | Models |
| :---- | :---- |
| 2.5% | Claude Fable 5.1, Fable 5.2, Mythos 5.1, Mythos 5.2 |
| 5% | Claude Opus 5.5, Opus 5.6, Sonnet 5.5, Sonnet 5.6 |
| 10% | Models not named above |

An estimate has to use the row for the model in question.